A customer support director named Elena sees her team's Claude bill each month as a single number. She wants to know which kinds of work account for the money, what came out of them, and where her agents keep getting stuck.

Claude Enterprise smart reports break the picture down. In a smart report, Claude analyzes a sample of a team's transcripts and groups the work into workstreams. For each workstream, the report shows the spend. It also shows the deliverables produced and the most common points of friction, and Anthropic gives a missing connector and a failed tool call as examples. Elena could therefore see how much each stream of her team's work cost, what it produced, and whether something like a missing connector was among the obstacles her agents met most often.